A billing specialist thinks in codes all day, so when she describes the variable she wants pulled from physicians' notes, she types "ICD-10-CM code for primary dx." A colleague suggests that the wording could be working against her.

The colleague has the guidance of the clinical-note-extract skill on his side. The skill, published in the healthcare plugin of Anthropic's anthropics/healthcare repository, advises writing `desc` in the note's language rather than the schema's. `desc` is the one-line description that the extraction worker reads to learn what counts as a variable. According to the skill, "Primary diagnosis as the clinician stated it" extracts better than "ICD-10-CM code for primary dx."

The specialist can still get her code. She rewrites `desc` in the clinician's terms and adds a check that looks the value up afterward:

```json
"check": {"kind": "terminology", "via": "icd10cm"}
```